**How many requests can one Claude apps gateway replica send upstream at once?**

*I'm doing capacity planning. Is there a concurrency cap per instance, and does a streamed reply stop counting once the first tokens arrive?*

There is a cap. Out of the box, each replica of the Claude apps gateway has at most 256 requests in flight to its upstreams at any moment. The number applies per replica.

A streamed reply does not free its slot when the first tokens show up. It keeps counting toward the 256 for as long as the stream runs and is released only when the stream ends. When you plan capacity, work from the full time a request stays open, including the whole streaming period, and not from how quickly responses begin.